**`/loop` in the Claude Desktop app**

`/loop` in the Claude Desktop app lasts only as long as its session: the loop ends when the session does. A scheduled task differs in that it keeps running. Claude Code 2.1.359, released January 5, 2027, improved `/loop` so that Claude explains this difference when cloud scheduled tasks aren't available, saying both that the loop ends with the session and that a scheduled task continues.